"A guide to the anatomy of effective commerce agents," published by Anthropic on September 2, 2026 and written by Ali Shazal and Matthew Koen, gives two techniques for shortening perceived latency (the time a user feels until the screen does something) without touching the model. The first is streaming UI components as they form. Each parameter of a presentation tool, meaning a tool call that represents a UI component such as a product carousel, is sent to the client as it streams, and the page renders progressively. The authors put a rendered commerce response at typically 500–700 output tokens.